Oskar freelances on several web projects and links one shared folder of rules into them:

```bash
ln -s ~/shared-claude-rules .claude/rules/shared
```

In one project he wants Claude Code to skip a file from that folder, and he isn't sure which location to name, the link or the real file.

Either works with `claudeMdExcludes`, the Claude Code setting that skips instruction files by path or glob pattern. For a rules file reached through a symlink, a pattern may match the file's path under `.claude/rules/` or its link target, and a match on either excludes it. This holds whether the file itself or its directory is the link. Patterns are compared with absolute paths.

Before v2.1.239, only a pattern matching the link target excluded the file, so on an older version Oskar must name the target.